**I assumed the Apify plugin for Claude can only look at a scraper's runs and has nothing for stopping one. Is that so?**

No, the Apify plugin for Claude does list a tool for stopping a run, named `abort-actor-run`. It is one of four tools that deal with runs of Actors, which is what Apify calls its scraping and automation tools. The other three are `get-actor-run`, `get-actor-run-list` and `get-actor-run-log`, whose names point to a single run, a list of runs and a run's log. The run tools are therefore three `get-` tools plus one for aborting.